Three working conventions guide the agent in Anthropic's example config for long-running Claude Code sessions: follow a progress-file convention, work on one feature at a time, and have proof before passing. They are written down in a single file, `.claude/CLAUDE.md`, which is part of the `claude-code-config` directory of the repository anthropics/cwc-long-running-agents and gets copied into a project with the rest of the `.claude/` folder.